**We run on Claude Platform on AWS. Can I trust the enforcement fields on user profiles to show every restriction or ban?**

No. On Claude Platform on AWS, `enforcement_status` and `enforcement_actions` don't always report actions.

Those are the two user profile fields that describe enforcement actions, the restrictions and bans Anthropic can place on an end customer's profile. `enforcement_status` summarizes them as `unrestricted`, `restricted` or `banned`, and `enforcement_actions` lists the open ones. Because reporting on AWS isn't always complete, a profile there that shows no action isn't proof that none is open. Keep that in mind if you poll these fields to monitor your end customers.